`name`, `enabled` and `permission_policy` make up the complete field list for an entry in the `configs` of an `mcp_toolset`, the Claude Managed Agents tool entry that grants access to an MCP (Model Context Protocol) server. `name` holds the bare tool name as the server reports it. A `type` field is not accepted there. Neither are the web settings that the agent toolset's `web_search` and `web_fetch` tools take, such as `allowed_domains` and `blocked_domains`.